# Review of a rollout plan for Claude Code Review

**The plan as submitted:** enable Claude Code Review on every repository during the plan trial, let PR Steward push fixes, and look at costs at the end of the month.

**Comment 1: set a cap first.** The plan counts on the trial to bound spend. Code Review has no monthly spend limit of its own until one is set, and that includes trials. Configure the limit for the Claude Code Review service at claude.ai/admin-settings/usage, where it applies to the entire organization.

**Comment 2: pilot before a wide rollout.** Choose a few representative repositories. Set **Review runs**, the option that controls when reviews start, to **Once after PR creation** or **Manual (@claude review)**. Once several reviews have run, visit claude.ai/analytics/code-review, pick the week or month holding most of them, and read **Avg $/run** per repository in the **Repository breakdown** table to build a monthly estimate.

**Comment 3: account for PR Steward.** Where it pushes fixes, you can skip Code Review on its pushes, which means fewer reviews to pay for.

**Comment 4: consider repository limits.** An Owner can go to **Organization settings > Claude Ship**, click **Edit** next to a repository, choose **Add limit** or **Change** in the **Monthly spend limit** row, fill in the **Code review** or **Steward** field, and click **Save**.